Running a query, looking at how a database is structured and managing its data can all happen inside a Claude Code coding session when the database is CockroachDB. Three core MCP (Model Context Protocol) tools handle this work: one executes SQL, one lists schemas and one lists tables. All three are supplied by the CockroachDB plugin for Claude Code, found in the Claude plugin marketplace.